Getting back the exact bytes a user uploaded to a Claude Enterprise chat is not guaranteed. An image may arrive as a processed copy. A slide deck, a Word file, or certain PDFs may arrive as text that claude.ai pulled out of them, still carrying the upload's name, with the original unavailable anywhere in the Compliance API. The reason is that Download file content streams what claude.ai stored for the file, which can differ from what was sent.